An agent can improve without any change to model weights if human feedback is converted into prompt or config edits. At ABC Legal, as Anthropic described on August 17, 2026, a weekly agent looks across everything at once and drafts such an edit as a pull request for a person to review and merge; this is the Tuner. Its input comes from the Harvester, which labels Slack thread replies and emoji reactions every hour or day. The work being graded comes from the Initial Agent, which usually acts in real time and logs each action. Together they form ABC Legal's self-improving loop on Claude Managed Agents.